The District of Columbia row of `STATES.md`, the Medicaid policy checklist in the `anthropics/healthcare` fraud-detection skill, is marked browser-only. At crawl time dc-medicaid.com returned a DNS SERVFAIL (a name-lookup failure), so the document IDs were taken from cache. DHCF policy is described as about 15 per-type MMIS billing manuals together with DCMR Title 29 rulemakings on dhcf.dc.gov. Non-emergency medical transportation (NEMT) is brokered through MTM, and no standalone Lab manual exists.